**Is Claude Code switching its default mode? I heard something about August.**

Yes, for some plans. Anthropic announced in the Claude changelog, under the title "Auto mode is becoming the default mode in Claude Code," that starting August 14, new Claude Code sessions on Pro, Max, and Team plans run in auto mode. The announcement is illustrated with a new session, launched with the `claude` command, whose mode line already reads "auto mode on." The change applies to new sessions on those three plans. Anthropic said auto mode stays opt-in on Claude Enterprise, the Claude API, Claude Platform on AWS, Amazon Bedrock, Google Cloud, and Microsoft Foundry.